A chief investment officer, Mei, notices that one analyst's notes on a favorite stock contain only good news. When she asks what would prove the idea wrong, the analyst has no answer.

The thesis-tracker skill in Anthropic's anthropics/financial-services repository (equity-research plugin) addresses both problems in its notes. First, an investment thesis, the core argument for a position, should be falsifiable: "if nothing could disprove it, it's not a thesis". Second, disconfirming evidence, meaning facts that cut against the argument, should be tracked as rigorously as confirming evidence.

The workflow gives these principles a place. A new thesis lists 3-5 key risks that would invalidate it, along with a stop-loss trigger that would prompt an exit. Each update log entry then states whether a development strengthens, weakens or neutralizes a specific supporting argument, so bad news is recorded in the same fields as good news.